Webhook `data.type` values in Claude Managed Agents form their own namespace, separate from the event types on the SSE (server-sent events) stream. Webhooks use names such as `session.status_idled` and `session.outcome_evaluation_ended`, while the stream uses `session.status_idle` and `span.outcome_evaluation_end`. Do not reuse SSE constants in a webhook handler. This Python handler, using the `anthropic` SDK inside Flask, matches on the webhook spelling:

```python
event = client.beta.webhooks.unwrap(
    request.get_data(as_text=True),
    headers=dict(request.headers),
)
data = event.data
match data.type:
    case "session.status_idled":  # webhook name, not the SSE name
        session = client.beta.sessions.retrieve(data.session_id)
```